A game developer double-clicks Claude Desktop and gets an empty window that ignores her clicks. Before she considers anything drastic, two steps address a blank or unresponsive screen at launch.

First she restarts the app. If the window is still blank, she checks for updates and restarts once the update is ready. How to check depends on the platform:

* On macOS, choose **Claude > Check for Updates…** in the menu bar.
* On Windows, press the **Alt** key and select **Help > Check for Updates…** in the menu. A copy installed from the Microsoft Store is updated through the Store.
* On Linux, where the app is in beta, update with apt.

Her machine runs Windows with a Store install, so she opens the Microsoft Store, updates there, and starts Claude Desktop again.